**I look after security alerts for our repos. A colleague said the GitHub plugin for Claude Code can go through Dependabot alerts too. Is that correct?**

Your colleague is right. Reviewing Dependabot alerts is one of the security features that the GitHub plugin provides in Claude Code, and examining code scanning findings is another. The plugin's listing in the Claude marketplace gives these two as examples of its security features. They come in addition to its other capabilities, which cover issues and pull requests, AI-assisted code review, GitHub Actions monitoring, build failure analysis and release management.